A genomics analyst is about to go on leave with an analysis half finished. Her colleague down the hall has agreed to take it over, and she wants him to continue from her exact stopping point without rebuilding everything.

Claude Science, Anthropic's product for scientific research, supports this kind of handoff on certain plans. When Anthropic announced on December 15, 2026 that Claude Science was moving from a standalone app into Claude on web and desktop, it said that users on Team and Enterprise plans can now share their work so colleagues can pick up where they left off. The plan is the condition to check, since Anthropic describes this sharing for Team and Enterprise. If the analyst's institute is on either one, she can share the work before leaving, and her colleague can carry on with it.